Who handles an environment problem in Claude Tag (Claude in Slack) depends on where it appears. Session-start failures that mention an environment in a channel belong with the Claude admin, the person managing the organization's Claude account at claude.ai. Repeated failures in a DM are yours to investigate: your account may be set to an environment that is no longer available, which you can check at `claude.ai/code`. The DM message in question starts "I couldn't find a Claude Code environment for your account."